**Latency pressure: when to use it**

Latency pressure means adding one sentence, saying that time matters, to the lead's task prompt and to each helper's brief in a multi-agent Claude team that sees a shared clock. The Claude Cookbook notebook "Multi-agent teams under latency pressure and budgets" recommends it when sooner is simply better and you have no number in mind. It needs no tuning. The authors, whose notebook defaults to `claude-fable-5-1`, have found the effect on answer quality small, but the notebook does not measure it, so check on your own task. Testing on Claude Opus 5 and earlier is incomplete.